**`deleted_at` and user-deleted projects**

`deleted_at` is set on a classic claude.ai project (a bundle of chats) after a user deletes it, and the Compliance API keeps listing that project for the Claude Enterprise organization. Projects in the new projects experience, where Claude coordinates one ongoing conversation, behave differently. Once a user deletes one, the API stops returning the project and its files, and the project's sessions are deleted with it.